**The `issue_refund` pattern for async tools**

`issue_refund` is an example of a custom tool designed safely for use alongside async tools on the Claude Messages API, where Claude keeps working during slow calls. The tool takes only the refund's ID. The function behind it looks up that refund's approval and returns a `tool_result` with `status: "failed"` if there is none. In this Python sketch, `result` is the `tool_result` block that the application has built, and `approvals` and `pay` are its own:

```python
def issue_refund(refund_id, result, approvals, pay):
    if refund_id not in approvals:
        result["status"] = "failed"
        return result
    pay(refund_id)
    return result
```